A Google Cloud batch prediction job is outside the reach of resumption tokens on Claude Models on Google Cloud (Google managed). Resumable Messages, in beta on this platform, uses such a token to let a later request continue a turn that stopped. For a request inside a batch prediction job the limit applies both ways: the request doesn't get a token, and it can't send one.